A new cloud administrator at a publishing house has inherited a Google Cloud project with no handover notes. Before he touches anything, he wants to see which encryption keys and which storage buckets the project uses for Claude on Google Cloud's Agent Platform, and how each region stands.

The Claude API has a beta endpoint for this, named Get Google-Managed Project Data Controls:

```
GET /v1/organizations/providers/google/projects/{project_number}/data_controls
```

He puts the project's number in place of `{project_number}` and sends the request. The response gives him the project's encryption keys and its storage buckets for Claude on Google Cloud's Agent Platform, together with each region's status. Changes go through a separate operation, a POST to the same path, so the GET suits his first look.